`managed-agents-2026-04-01` was replaced on Claude Managed Agents memory store endpoints on July 2, 2026, by the `agent-memory-2026-07-22` beta header. The two cannot be combined there: a request carrying both gets a `400` error. The older header was also scheduled to adopt the newer one's behavior for listing memories on July 22, 2026. A memory store request using the replacement sends:

```
anthropic-beta: agent-memory-2026-07-22
```